**Questions and answers on Anthropic's "Zero Trust for AI Agents"**

**Why does the guide treat agent security as its own problem?**
In its concluding part, "From principles to practice", Anthropic's guide argues that the threats facing AI agents are unique and differ from those of traditional IT. It presents Zero Trust as the framework for addressing them.

**Which capability tells a team what an agent did?**
The guide gives that job to observability, which reveals what happened. Attribution comes from identity, which also enables access control.

**What catches or blocks an attack?**
Behavioral monitoring detects anomalies, according to the guide, and input and output controls prevent attacks at boundaries. Defensive operations, it says, move at the speed of the threat.

**What supports recovery?**
The guide assigns recovery to integrity protections.

**Can an organization leave one of these capabilities out?**
The guide warns against it. If one capability is skipped, it says, attackers exploit the gap.

**How does this relate to regulation?**
For regulated industries, the guide names five regimes that already impose requirements aligned with Zero Trust: HIPAA, FINRA, GDPR, FedRAMP, and the EU AI Act.

**Is there time pressure?**
The guide describes pressure from two directions. Adoption deadlines are approaching, and competitive pressure means that agent deployments aren't slowing down.